**Design Note: Grading a Claude Email-Drafting Feature**

**Context.** The feature uses Claude to draft emails. Drafts are open-ended, with no single correct text but clear quality criteria. No earlier version exists to compare against, and the team wants an absolute number for each case instead of a win rate.

**Grader.** These conditions point to a model-graded pointwise rubric. A second Claude call receives the input, one draft and the rubric, and it returns a score with a short explanation.

**Rubric style.** Each criterion is a concrete claim that the judge can check, such as "the draft answers the question asked in the incoming message". Vague scales like "rate helpfulness 1-5" are excluded. Should the team later move to a pairwise judge, which compares two drafts, the rubric keeps this style.

**Judge model.** Three options were weighed:

| Model | Suits |
|---|---|
| `claude-haiku-5-5` | Cheap, fast grading that can run on every PR |
| `claude-sonnet-5-6` | A balanced middle |
| `claude-opus-5-6` | Nuanced criteria that a weaker judge would miss, at higher cost |

The team wants a run on every PR and picks `claude-haiku-5-5`. The drafting feature runs on a different model, which matters because the exact model under test should not grade its own output.

**Alternative considered.** A human spot-check, in which a person grades a small curated subset by hand, is meant for outputs where even a rubric is hard to write. In that situation a few human grades may outweigh a hundred model grades. Here the rubric can be written, and hand grading would restrict how often the eval runs, so it was not chosen.